**Thirty quiet seconds, then a final check**

Thirty seconds can pass between events while a schema-constrained Claude stream is paused, so a client that gives up on an idle connection at or below that mark risks cutting off the response. The events marking such a pause are `ping` events, and the timeout belongs above their 30-second spacing. Staying connected isn't enough to trust the structured output. The stop reason has to be checked before use, and it is found in the `message_delta` event.